**Q: I came across something called Unstructured Foundation in the Claude marketplace. What is it for?**

Unstructured Foundation is a plugin listed among the plugins in the Claude marketplace on claude.com. According to its listing, it has two purposes: connecting sources and searching processed documents. The listing puts it in one line: "Connect sources and search processed documents with Unstructured Foundation." In practice, that means the plugin covers both the setup side, where you connect the sources, and the lookup side, where you search the documents that have been processed. The plugin exposes this functionality through MCP (Model Context Protocol) access. Its listing is at https://claude.com/marketplace/plugins/unstructured-foundation.